Building a chess-training app, a developer tuned the main agent's request for deep analysis of the move-validation code, then wrote the helper agents' requests separately and left that setting out.

In Anthropic's orchestration mode example for the Claude API, subagents (the parallel helpers) inherit the main loop's effort level because both use one `EFFORT` constant. With the Python SDK, every subagent request is streamed:

```python
MODEL = "claude-opus-5-6"
EFFORT = "xhigh"

with client.messages.stream(
    model=MODEL,
    max_tokens=64000,
    system=subagent_system,
    output_config={"effort": EFFORT},
    tools=[BASH_TOOL, REPORT_TOOL],
    messages=messages,
    timeout=REQUEST_TIMEOUT_SECONDS,
) as stream:
    response = stream.get_final_message()
```

`subagent_system` is the helper's system prompt, and the tools are bash and `report_findings`. `max_tokens` is 64000, and `stream.get_final_message()` supplies the complete response. Effort set at the top level of a request, as here, needs no beta header.